**Pressing Enter in a pane doesn't reach Claude**

Dmitri, a data analyst, wrote a Claude Code mod, a plugin with code that draws its own interface. Its pane has a field labeled "Question". He types into it, presses Enter, and expects Claude to start answering, but the conversation stays still.

This is how the `Input` element behaves. Pressing Enter calls the field's `onSubmit(value)` callback with the text, and submitting does not start a turn. A turn begins only if that callback calls `$.prompt.submit`.

So Dmitri has two options. For a field that should reach Claude, he calls `$.prompt.submit` inside `onSubmit`. For a field that only collects text, such as a scratch list, he leaves that call out:

```javascript
onSubmit: async (value) => {
  notes = [...notes, value.trim()]
  $.ui.invalidate('ui.render')
  await $.store.set('notes', notes)
}
```

That version updates the pane and saves the list without starting a turn.